Reading comes before clicking when a company that uses Claude through a vendor is ready to act on its approval: it starts by learning what getting access changes. Next it visits https://portal.anthropic.com, Anthropic's Verification Portal, and looks under **Programs**. The setup button shown there, for example **Finish setup**, leads to a question about every organization, answered with the setup guide's meanings of internal use and customer use. These are the opening steps for turning on Enterprise Frontier Safeguards (EFS), which is in beta.